# Worked example: a landscape document with a numbered footer in `docx`

This example follows the `docx-js.md` tutorial from the resume-generator demo in anthropics/claude-agent-sdk-demos. The aim is a landscape Word file with one-inch margins, a right-aligned header, a "Page X of Y" footer, a tabbed line and a forced page break.

```javascript
const doc = new Document({
  sections: [{
    properties: {
      page: {
        margin: { top: 1440, right: 1440, bottom: 1440, left: 1440 },
        size: { orientation: PageOrientation.LANDSCAPE },
        pageNumbers: { start: 1, formatType: "decimal" }
      }
    },
    headers: {
      default: new Header({ children: [new Paragraph({
        alignment: AlignmentType.RIGHT,
        children: [new TextRun("Header Text")]
      })] })
    },
    footers: {
      default: new Footer({ children: [new Paragraph({
        alignment: AlignmentType.CENTER,
        children: [new TextRun("Page "), new TextRun({ children: [PageNumber.CURRENT] }), new TextRun(" of "), new TextRun({ children: [PageNumber.TOTAL_PAGES] })]
      })] })
    },
    children: [
      new Paragraph({
        tabStops: [
          { type: TabStopType.LEFT, position: TabStopPosition.MAX / 4 },
          { type: TabStopType.CENTER, position: TabStopPosition.MAX / 2 },
          { type: TabStopType.RIGHT, position: TabStopPosition.MAX * 3 / 4 }
        ],
        children: [new TextRun("Left\tCenter\tRight")]
      }),
      new Paragraph({ children: [new PageBreak()] })
    ]
  }]
});
```

Page setup lives in the section's `properties.page`. Margins are measured in DXA, twentieths of a point, so 1440 equals one inch. The `formatType` value `"decimal"` can be swapped for `"upperRoman"`, `"lowerRoman"`, `"upperLetter"` or `"lowerLetter"`.

Headers and footers are also set on the section, each under a `default` key. In the footer, `PageNumber.CURRENT` supplies the X and `PageNumber.TOTAL_PAGES` supplies the Y, each passed in the `children` of its own `TextRun`.

The first body paragraph defines three tab stops as `{ type, position }` objects, and `\t` characters separate the segments of its text.

The last paragraph holds the page break. The tutorial marks this as critical: a standalone `new PageBreak()` creates invalid XML that Word cannot open. Setting `pageBreakBefore: true` on the paragraph that should begin the new page is the alternative.